**A static JSON policy isn't flexible enough for us. Is there a way to have a program generate Claude Code's managed settings when it starts, and do those get layered on top of our existing policy?**

There is a way, but the result replaces your policy instead of layering on it. A `policyHelper` is an executable that your MDM policy or managed settings file names, and Claude Code runs it at startup to compute managed settings.

When the managed source that Claude Code selected configures a helper and the helper emits a `managedSettings` object, that object becomes the only managed settings for the session. This covers even the keys Claude Code would otherwise read from every admin source, apart from a few keys. If you rely on login keys such as `forceLoginOrgUUID` or `forceLoginMethod`, copy their values into the helper's output so that they still apply.